**Scope-change recovery procedure in Linked billing (Claude Platform, beta)**

The recovery procedure applies when a code exchange for a change of scopes fails with a 5xx response, which may have ended the customer's earlier connection. It has at most two steps:

1. Send the customer to approve again, asking for the new scopes.
2. If the exchange for that approval returns `invalid_grant`, unlink the customer and have them link again.

Linked billing, which bills Claude API requests to a customer's Claude organization, is in beta, and its behavior can change.